Narrowing a memory store listing by creation time takes up to two optional strings in the Anthropic Terraform provider (public beta). A lower bound keeps stores created at or after that moment, inclusive, and an upper bound keeps stores created at or before it. On the `anthropic_beta_bedrock_memory_stores` data source, the lower bound is `created_at_gte` and the upper bound is `created_at_lte`. This example uses only the lower one.

```hcl
data "anthropic_beta_bedrock_memory_stores" "recent" {
  created_at_gte = var.since
}
```